Whether a person has been added to the university's single sign-on (SSO) application is the question that sorts existing Claude users into two groups. It applies to anyone who already has a Free, Pro, or Team account registered with a university email address. Administrators need to consider both the added group and the not-added group when they enforce SSO on a Claude for Education account.